**Where a mixing assistant on Claude Opus 5.6 can ship**

A music-production plugin gives mixing advice across all-night studio sessions using Claude Opus 5.6. It shrinks the early conversation without interrupting the producer. Partners now ask to host the plugin on their preferred clouds, and the developer wants to keep the model fixed.

The plugin depends on background compaction, a Messages API beta (`compact-2026-09-04`) that writes a summary while the conversation continues and swaps the block in afterward. For Claude Opus 5.6, five platforms list it:

- the Claude API
- Amazon Bedrock (bedrock-runtime), through the InvokeModel API with the beta in the request body
- Claude Platform on AWS
- Claude Models on Google Cloud (Google managed)
- Microsoft Foundry (hosted on Anthropic)

Amazon Bedrock and Microsoft Foundry (hosted on Azure) do not list Claude Opus 5.6 for this feature. Partners on those two could use Claude Opus 5.5, which both list.